With `/claude-api`, Claude can either inspect a project or change it for Claude Sonnet 5.6. This request checks what would break and tells Claude to leave the code alone:

```text
/claude-api list what breaks moving to claude-sonnet-5-6. Don’t edit code.
```

This one has Claude migrate an existing project to the new model:

```text
/claude-api migrate this project to claude-sonnet-5-6
```